**Which setting tells the Zoom client what page to load for my app, and can I skip it?**

The variable is `ZOOM_APP_URL`, described as the URL loaded by the Zoom client. In the Zoom Apps SDK environment variables reference of the partner-built Zoom plugin, in Anthropic's knowledge-work-plugins repository, its requirement level is "Usually". That is short of the "Yes" given to `ZOOM_APP_CLIENT_ID`, `ZOOM_APP_CLIENT_SECRET` and `ZOOM_APP_REDIRECT_URI`, but most Zoom Apps should expect to set it. To find the value, open Zoom Marketplace, choose your Zoom App and go to Basic Information, where it appears as the Development URL / Home URL.